**Configuring and authenticating Semgrep in Claude Code**

Installation is followed by one more step before the Semgrep security plugin begins working on its own in Claude Code: Semgrep has to be configured and the user's account has to be authenticated. A single command covers both tasks, and the plugin's listing in the claude.com marketplace says to run it after installing. The command to enter is:

```
/semgrep-plugin:setup_semgrep_plugin
```